A manager who wants to draft a stronger review or get ready for a people conversation, and an employee who needs to submit an update, can do so without leaving the Claude conversation. That is the claim Lattice's Claude marketplace listing makes for Lattice MCP, the connection that carries performance-management context from Lattice into Claude.